**Q: Is there a way for an Agent Skill to pre-approve the tools it runs? And will that work in every agent?**

Yes to the first question, but not necessarily to the second. The optional `allowed-tools` field in `SKILL.md` frontmatter names the tools that are pre-approved to run. Its value is a single space-separated string:

```yaml
allowed-tools: Bash(git:*) Bash(jq:*) Read
```

This example has three entries, `Bash(git:*)`, `Bash(jq:*)` and `Read`, separated by spaces, with no commas or YAML list syntax. The field is marked experimental in the Agent Skills specification, and support for it may vary between agent implementations. Don't assume that every agent that loads your skill will treat `allowed-tools` the same way.